# Troubleshooting files generated with the `docx` JavaScript library

The resume-generator demo in anthropics/claude-agent-sdk-demos ships a docx skill whose tutorial, `docx-js.md`, names several mistakes that damage the output. Each entry below starts from a symptom and gives the cause and the fix that the tutorial states.

**Word cannot open the file.** Look for a `new PageBreak()` that stands on its own, which produces invalid XML. Wrap it as `new Paragraph({ children: [new PageBreak()] })`, or set `pageBreakBefore: true` on the Paragraph that should open the next page.

**Table cells have a black background.** `ShadingType.SOLID` causes this. The tutorial says to always use `ShadingType.CLEAR` for cell shading.

**The table of contents is broken.** A heading paragraph may have been given a custom `style`. With `new TableOfContents("Table of Contents", { hyperlink: true, headingStyleRange: "1-3" })`, headings must rely on `HeadingLevel` alone, as in `new Paragraph({ heading: HeadingLevel.HEADING_1, children: [new TextRun("Title")] })`.

**Bullets do not work as a real list.** Unicode bullets typed into text create fake lists. Use a numbering configuration with the `LevelFormat.BULLET` constant, not the string `"bullet"`, and include `text: "•"`.

**A second numbered list starts at 4 instead of 1.** Paragraphs that share a numbering reference continue the same count. A different reference restarts at 1, so each separate numbered section needs a unique reference name.

**An image was added with fields missing.** `ImageRun` requires `type`, which is one of png, jpg, jpeg, gif, bmp or svg. All three `altText` fields are required as well, and `rotation` is given in degrees.

```javascript
new ImageRun({
  type: "png",
  data: fs.readFileSync("image.png"),
  transformation: { width: 200, height: 150, rotation: 0 },
  altText: { title: "Logo", description: "Company logo", name: "Name" }
})
```